The library marketplace is a plugin marketplace owned by a Claude Enterprise organization, with the source `manual`, meaning that its Plugins are uploaded. It is the destination for uploads that name no marketplace. The library marketplace does not exist from the start: it is created the first time something is put in it. From then on it shows up in the results of List Plugin Marketplaces (`GET /v1/organizations/plugin_marketplaces`) in the Plugins API.